Anthropic's guide "The AI Investment Firm" illustrates cross-asset questions to Claude, answered through market-data connectors, with three desks. A fixed-income desk can ask for bond relative value under a rate shock. A digital-asset desk can ask about funding rates and on-chain liquidity. An event-contract desk can compare pricing across venues.